**Q: Where do my jurisdiction answers end up after ip-legal setup?**

They go into two places in your practice profile, the file that the cold-start-interview skill of the ip-legal plugin (anthropics/claude-for-legal) writes at `~/.claude/plugins/config/claude-for-legal/ip-legal/CLAUDE.md`. The jurisdiction answers are recorded in `## IP practice profile` under `Registered in:`. Enforcement geography, meaning where you enforce your rights, is noted in `## Enforcement posture`. If you later want to check which jurisdictions the profile lists, look under the `Registered in:` label. If you want to check where it says you enforce, look under the enforcement heading.